Mei runs a weekly learning session for six backend engineers. She needs one recording that works for the colleague who has installed nothing yet and also for the tech lead who wonders how a whole team would use AI agents together.

Anthropic's on-demand webinar "Claude Code: Foundations" spans that range in one hour, in three stages. First, it goes "from a cold install to a fixed bug," starting with nothing set up and ending with a repaired defect. Second, it shows how to teach Claude the rules of a codebase. Third, it shows how teams scale a single agent into a fleet. Mei's newest colleague gets the setup and first task, and the tech lead gets the part about growing beyond one agent. Claude Code is the agentic coding tool that all three stages use.